**Outside of coding, what did startups most often speed up with Claude?**

Self-service data analytics was one of the most common processes, according to Anthropic's "The Claude Code guide for startups" (August 20, 2026), which drew on interviews with more than a dozen startups. Clay built an internal analytics agent. Heidi uses Claude Code to categorize customer and clinician feedback alongside usage data, in order to surface signals that matter for product insights. Two companies put the capability into what they sell: ClickHouse and Omni both ship products that package this type of AI data analysis, powered by Claude. The guide says nearly every company had some process for making quick decisions with fresh data, including unstructured data.